**Questions and answers: Zocks, meetings and client history**

*Where is Zocks listed, and how is it added?*
Zocks appears in the Claude marketplace at claude.com/marketplace/plugins/zocks. The page carries an "Add to Claude" link, and Zocks can be added to Claude from that listing.

*How does the listing summarize Zocks?*
Its one-line tagline is "Analyze client conversations, patterns, and insights."

*Which Zocks tools concern meetings?*
There are three, and each name starts with the word `meetings`. They are `meetings_list_past_sessions`, `meetings_list_upcoming_sessions` and `meetings_get_transcript`. The first two names point in opposite directions in time, one toward past sessions and the other toward upcoming sessions, while the third refers to a transcript.

*What does the listing claim Claude can do once it has Zocks context?*
According to the listing, access to client context through Zocks lets Claude analyze client history. Two kinds of finding are named explicitly, tax considerations and estate planning signals, and the listing adds "other client-specific insights" as a broader category.

*Who is expected to act on those findings?*
Financial advisors are. The listing presents what Claude surfaces as insights "advisors may want to explore further," so the findings are framed as subjects for an advisor's own follow-up.